Most mornings, the in-house counsel at a consumer electronics brand opens mail from other people's lawyers asserting claims against her company. She rarely sends such letters herself. Today another has arrived, and she needs to sort out how to handle it.

In the claude-for-legal litigation-legal plugin, the demand-draft skill is not the tool for that job. It turns a completed intake into an outgoing demand letter, which is inherently an assertion by the sender, and its default posture is plaintiff/claimant. For in-house defense practitioners who receive demand letters more than they send them, it routes to the `demand-received` skill instead. That skill handles inbound triage, which is the situation on her desk: a demand made against her company, not one she is making.